`clientId, clientSecret, scopes` and `tenantId, clientId, authFlow` are two of the setting lists that can follow Claude Code's in-app sign-in message `one of these is missing, too long, or can't be used`. Both point to fields on the Enterprise Admin Console **Connection** page. For the first, the admin fills in **Google OAuth client ID** and **Google OAuth client secret** and checks **Google OAuth scopes**. For the second, the admin fills in **Entra ID tenant ID** and **Entra ID client ID**; the tenant ID is the **Directory (tenant) ID** of the app registration.